**Lowering effort for routine follow-ups in a cached chat**

After a demanding analysis, a user may move on to simple follow-up questions that call for a different effort, while the long prompt stays cached. On Claude Fable 5.1, Claude Mythos 5.1, or Claude Opus 5, insert a `role: "system"` message into `messages` and set `output_config.effort` on it. Turns after that message use the new effort, and the prompt cache survives. The request needs the beta header `mid-conversation-output-config-2026-07-01`. This feature is called per-message effort. Its beta opened on the Claude API on September 1, 2026 and reached Google Cloud two days later, on September 3.